**The Beautiful.ai plugin: building and revising decks in the chat**

Beautiful.ai is a plugin listed in the Claude marketplace on claude.com. Its listing says that the new plugin "builds and edits presentations with you, in the chat." The work it describes falls into three parts: creating a deck, continuing to change a deck, and checking the result.

Creation starts from a description. The user says what they need, and according to the listing the result is a designed deck that appears in the user's workspace and is built on their Brand Kit.

Editing is not limited to new material. The plugin can keep going on the deck it has just produced, and it can also work on any deck the user already has. The listing names five kinds of change:

- rewriting slides
- adding slides
- redesigning slides
- adding images
- restructuring the deck

These range from changes to a single slide, such as a rewrite or a redesign, to a change in how the whole presentation is organized.

The third part is a check on appearance. The listing states that the Beautiful.ai plugin checks how each slide renders, meaning how the slide looks once it is displayed, and that it fixes what looks wrong. In the listing's account the check applies slide by slide, and the plugin does the correcting as well as the checking.